Every deploy of a warehouse inventory agent causes the same trouble. The TypeScript process that runs the agent's stock-count tool restarts, forgets which calls were pending, and leaves the Claude Managed Agents session waiting. Flaky warehouse Wi-Fi does similar damage when the event stream drops. The developer is sketching a private database table to track call progress.

Anthropic's reference custom tool loop for Managed Agents in TypeScript (`@anthropic-ai/sdk` 1.19.0 or later) solves this by keeping each call's state from the session's own events. Custom tools are the ones that the client's code executes, and the session records the calls and their answers as events such as `agent.custom_tool_use`, `user.tool_confirmation` and `user.custom_tool_result`. The loop reads the session history when it starts, so the client can reconnect after a dropped stream or restart its process. One consequence matters: a tool that was running when the process died runs again.